**Q: `tool_choice` values? And what happens if I never set it?**

In the Claude API, `tool_choice` governs when Claude uses the tools in your request. It takes four values:

- `{"type": "auto"}`: Claude decides whether to use tools.
- `{"type": "any"}`: Claude must use at least one tool.
- `{"type": "tool", "name": "..."}`: Claude must use the tool you name.
- `{"type": "none"}`: Claude cannot use tools.

Leaving the parameter unset gives you `auto`, the default, so a tool call may or may not happen.

The two forcing values depend on the model. Claude Fable 5.1 and 5.2, Claude Mythos 5.1 and 5.2, Claude Opus 5.5 and 5.6, and Claude Sonnet 5.5 and 5.6 return a 400 for `any` and `tool`.